Brendan Kereiakes, a product lead at ClassDojo, explained in Anthropic's case study why tone counted in the company's selection of Claude. He said many AI models struggle with humor, emotion and conversation, whereas Claude (no version is named) "consistently produced responses that felt warm, thoughtful, and aligned with the way teachers and families naturally communicate." Kereiakes called this particularly important because teachers aren't professional prompt engineers and need tools that work intuitively.